**Our GitHub branch rule needs one approval. With Claude Approvals on, what actually counts toward that number?**

Claude's approving review can. GitHub can count it as one approval, so a branch rule that requires one approval can be met by Claude's review alone. If you don't want that for a rule, use `claude: comments` in its verdict, and Approvals doesn't post Claude's approval.

Two things that you might expect to count don't. GitHub doesn't count an author who fills a seat (an approval that your Approvals policy asks for), and it doesn't count an `@claude approve` comment. Because the two tallies differ, where you require the **Claude Approvals** check, require no more than one approval in GitHub and ask for more people in `seats`.